HIPAA-ready access, which Anthropic calls HIPAA readiness, is designed for organizations handling protected health information (PHI), and under it data can be retained with safeguards that protect PHI. It is available on Claude Platform on AWS and on Claude Models on Google Cloud (Anthropic managed). Its requirements are documented separately for each of these platforms, so an organization needs to meet the requirements written for the platform it actually uses.